One tool is all that the Claude marketplace shows for its demo viewer of PDF documents, a connector that renders PDFs only from a limited set of allowed URLs (arxiv.org, for example) for security reasons. The tool's name, written in lowercase with an underscore, is `display_pdf`. It belongs to the connector listed on claude.com under the name PDF Viewer.